**If I set both `MCP_TOOL_TIMEOUT` and a `timeout` on one server in `.mcp.json`, which wins in Claude Code? And what happens with a tiny value like 500?**

The per-server `timeout` field wins for that server. `MCP_TOOL_TIMEOUT`, the environment variable that limits MCP tool execution in milliseconds, continues to apply to servers without their own `timeout`.

Values below 1000 are handled differently in the two places. In the environment variable, Claude Code floors them to one second, so `MCP_TOOL_TIMEOUT=500` behaves as a one-second timeout. In the per-server field, a value below 1000 is ignored, so a `timeout` of 500 in `.mcp.json` doesn't take effect. Use 1000 or more there.